**`anthropic.messages.create` spans for Message Batches**

`anthropic.messages.create` is the tracing span that the Claude API emits for the requests in a Message Batch when it processes them. A large batch can therefore send many spans. With Full content, the telemetry destination setting that includes prompts and responses, the spans carry each request's prompt and reply. You can turn the spans off for one batch: send that batch's create request with a `traceparent` header in which the sampled flag is off.